Enterprise plan admins, and the security, compliance and governance teams who oversee how Claude is used in an organization, have a half-hour Anthropic session built for them. In it, Anthropic's Product team presents recent launches for securing and governing Claude across an organization, with a preview of what is coming and time for Q&A. The 30-minute session is available on demand as the webinar "Securing & Governing Claude: The Compliance API and Security Integrations".